Sprint planning for a moving company's quote-email drafter includes a ticket to have its AWS jobs sign in to Claude with their AWS identity. The lead wants to know what must be in place before the ticket can start.

The feature is Workload Identity Federation (WIF), in which a workload exchanges an AWS-signed OIDC token for Claude API access. The checklist covers both AWS and Anthropic:

- The workload, whether an EKS pod, ECS task, Lambda function, or EC2 instance, has an IAM role attached.
- The `aws` CLI or an AWS SDK is available inside the workload.
- Whoever does the setup has permission in the Claude Console to create service accounts, federation issuers, and federation rules for the Anthropic organization.

The assigned developer should also be familiar with those three WIF concepts, since the setup registers an issuer, creates a service account, and creates a rule.